`Schema: &contact` passes a pointer to your struct variable in the Claude Go SDK's beta struct-as-schema feature for structured outputs (schema-following JSON from Claude). It sits inside `anthropic.BetaJSONOutputFormatParam`, under `OutputConfig`. The SDK unmarshals Claude's response into `contact`, so the returned message can go to `_`. Still check `err`.

```go
// ContactInfo is a struct with json tags
var contact ContactInfo
_, err := client.Beta.Messages.New(context.Background(), anthropic.BetaMessageNewParams{
	Model:     anthropic.ModelClaudeOpus5_6,
	MaxTokens: 1024,
	Messages: []anthropic.BetaMessageParam{
		anthropic.NewBetaUserMessage(anthropic.NewBetaTextBlock("Extract: John Smith, john@example.com")),
	},
	OutputConfig: anthropic.BetaOutputConfigParam{
		Format: anthropic.BetaJSONOutputFormatParam{Schema: &contact},
	},
})
if err != nil {
	panic(err)
}
```